Claude Duet is Anthropic's proactive agent for work, and among its functions it keeps track of what a user has committed to. Anthropic's example, from the December 10, 2026 launch post, is an update that the user promised to send to a manager. Besides remembering the promise, Claude Duet can draft that update proactively, without being asked, and leave it for the user to review.